**Serving a model that refuses system messages without altering your records**

Your router may land on a Claude model, such as Claude Opus 4.7, that returns a 400 error when the conversation holds system-role messages. Build a one-off request for it: omit those messages, and fold the instructions or tool changes it needs into the top-level system prompt and tools. Storage stays untouched. Changing earlier content can invalidate thinking blocks, but on the Claude API the prefix check passes over models without preserved thinking and their blocks. The messages being filtered are those with `role: "system"`.